The AUTONOMAD travel plugin for Claude lists seven tools besides its search tools:

```
create_booking_intent
preview_booking_change
request_booking_change
cancel_booking
get_updates
get_capabilities
message_autonomad
```

Four of these have "booking" in their names: `create_booking_intent`, `preview_booking_change`, `request_booking_change` and `cancel_booking`. Two begin with `get_`, and the last carries the plugin's own name.